Disconnecting Slack from an organization for Claude in Slack can affect one workspace or every workspace in a Slack Enterprise Grid organization. The Claude Compliance API feed (`GET /v1/compliance/activities`) shows which through an optional, nullable `scope` of `workspace` or `enterprise_grid`, and that value also says whether the required `slack_team_id` is a team id or a Grid org id. Do not infer this from how the id begins, since some legacy workspaces have team ids starting with E. The activity is `slack_workspace_claim_revoked`, a `SlackWorkspaceClaimRevoked` object.